**What credential a session receives after Google sign-in**

A short-lived access token is what each session gets when a user of Claude Desktop on 3P has signed in with a Google account for Google Cloud's Agent Platform (formerly Vertex AI). The app keeps it fresh through background renewal. To obtain it, the app goes to Google once more with a stored credential that never leaves the app for the session. That stored credential is the Google refresh token from in-app Google sign-in.